**A progress bar that fills too slowly**

An oral-history app lets archivists drag interview transcripts into a tray, and a meter shows how much of the model's 1M-token window is used. The meter divides the word count by 750,000, a constant chosen for an older Claude model. At 600,000 words it reads a comfortable 80%.

On the current tokenizer, introduced with Claude Opus 4.7, that tray is already too full. A tokenizer splits text into the tokens that a model counts, and this one fits fewer words per token. One million tokens now holds roughly 555k words, or about 2.5M Unicode characters. The figure of about 750k words applies to models before Claude Opus 4.7.

The meter should use 555,000 words or 2,500,000 characters as its full mark for models on the current tokenizer. Both numbers are approximations, so leaving some margin is sensible.